**Q: I'm starting a Flutter app on the Zoom Video SDK. Does Anthropic's plugin repo say anything about how to organize event handling?**

It does. The partner-built Zoom plugin in the anthropics/knowledge-work-plugins GitHub repository has a video-sdk skill, and that skill includes a Flutter example titled "Event Handling Pattern." The example opens with a single instruction: "Bind the SDK event listener early and route events through one reducer/state manager."

Two ideas sit in that sentence. One concerns timing: attach the listener early in the session's life. The other concerns structure: send the SDK's events through one reducer or state manager, meaning a single place that takes in each event and updates the app's state, instead of several separate places. The file lives at `partner-built/zoom-plugin/skills/video-sdk/flutter/examples/event-handling-pattern.md`.